Service lasts only until the old pods restart when a Claude Enterprise MCP tunnel's Helm rollout is stuck, which is why the fix can't wait. Look at one of the new pods and match its status to a remedy. A cluster that may lack space for the additional pod a rollout creates is the thing to check when that status is `Pending`.